A founder who runs a small coffee roastery has little time. She worries that an audit of her company's brand documents will hand her a list of unresolved problems with no hint about what to do.

The discover-brand skill in Brand Voice, Tribe AI's plugin for Claude Cowork, is written to avoid that. When its discovery agent meets ambiguity it cannot resolve, such as conflicting documents or inconsistent terminology across platforms, it raises an open question. According to the skill, every open question includes an agent recommendation.

The skill also tells Claude how to present these questions: as "confirm or override", not as dead ends. For the founder, each question therefore arrives with a proposed answer attached. She can confirm the agent's recommendation if it is right, or override it with her own decision if it is not.